"Show this instruction for one step only" is what the author of a museum audio-guide drafting agent wants. Claude looks up exhibits through tools, and the app currently adds a nudge and erases it afterwards, which breaks the Claude API prompt cache from that point.

A turn-scoped system message replaces that workaround. It is a `role: "system"` entry in `messages` with `clear_at: "next_user_message"`, and it requires the beta `mid-conversation-system-clear-at-2026-08-21`:

```json
{"role": "system", "content": "Keep this stop's script under a minute.", "clear_at": "next_user_message"}
```

Availability matches mid-conversation system messages, including their platform limits: Claude Opus 5, Opus 5.6, Opus 5.5, Opus 4.8, Fable 5, Fable 5.1, Fable 5.2, Mythos 5, Mythos 5.1, Mythos 5.2, Sonnet 5.6, Sonnet 5.5 and Haiku 5.5. Claude Sonnet 5 is excluded. On Claude Sonnet 5.5, it shouldn't follow every tool result, because that model can ignore such reminders.